Liner notes for a jazz reissue label need session dates and personnel. Asked who played bass on one recording, the label's helper agent sends back a career overview with nothing to trace.

In a Claude Managed Agents multiagent session (beta), only a subagent's report returns to the lead, so the worker's prompt should shape that report. The research pattern's worker is told to answer exactly the question given and to report concise findings, with a source URL or file path for every claim. Its `description` states what to hand it: one well-scoped question. In the Python SDK, these are arguments to `client.beta.agents.create`:

```python
name="Web researcher",
description="Fast, low-cost, read-only researcher. Give it one well-scoped question; it searches, reads, and reports findings with sources.",
model="claude-haiku-5-5",
system="Answer exactly the question you are given. Search and read as much as you need, then report concise findings with a source URL or file path for every claim.",
```

The lead can then check those sources before writing.